Key creation in the Claude Console depends on two permissions. Your role has to allow creating a Developer API key, the secret used to call the Claude API, and an organization admin must not have turned key creation off. When either one stands in the way, the **Create key** button on the API keys page may be missing or disabled. Checking which roles can create which key is worth doing before you begin.